A developer who wants users to join or start scheduled Zoom meetings from inside an internal Electron desktop app can divide the work this way: sign-in happens in the developer's app, minting the SDK JWT (JSON Web Token) is the backend's job, join/start is embedded in the Electron app, and mute, video, chat and share are left to controllers. The Zoom plugin for Claude, found at `partner-built/zoom-plugin` in `anthropics/knowledge-work-plugins`, calls this design the "desktop internal meeting client" in its Meeting SDK Electron skill.